**Q: Do I have to manage a separate OAuth token for every customer in Claude Linked billing? All our Claude calls go through our own servers.**

No. Per-customer credentials in Linked billing (a feature of the Claude Platform OAuth beta) are optional in your setup. When every request that bills a customer comes from your own back end, you can skip them and bill customers as your operator service account instead. A customer's own OAuth access token, which can bill only that customer, is useful when code outside your full control calls Claude, for example inside an agent's sandbox or a single-tenant deployment. There it limits the damage of a bug or leak to one customer. With back-end-only traffic, you don't need it.